# Glossary: the identifiers in an async tools program

Several names and IDs pass through a Python client for async tools, a beta feature of Claude Managed Agents (beta header `managed-agents-2026-04-01`). Each one has a separate job.

**Tool name.** The `name` field of a custom tool, which is a tool that your own code executes. It sits in the agent's `tools` list beside `"type": "custom"`, a `description`, and an `input_schema`, a JSON object schema with `properties` and `required`. Async tools add no field to this definition.

**Agent ID.** The value of `agent.id` after `client.beta.agents.create` returns. It begins with `agent_`, and you need it for the next step, creating a session.

**Session ID.** The ID of a session created for that agent with async tools turned on. It begins with `sesn_` and is the first argument when you stream or send events.

**Call ID.** The `id` of an `agent.custom_tool_use` event. The client copies it into `custom_tool_use_id` so that a result is tied to the right call.

The session ID and the call ID appear together when a result goes back:

```python
client.beta.sessions.events.send(
    session_id,
    events=[
        {
            "type": "user.custom_tool_result",
            "custom_tool_use_id": call_id,
            "content": [{"type": "text", "text": text}],
            "is_error": is_error,
        },
    ],
)
```

**`is_error`.** A boolean on the result: `True` reports a failed tool run, and `False` reports a successful one.

**Event type.** The `type` string that tells the platform what the client is sending. The same `events.send` method carries `user.message` for a message and `user.custom_tool_result` for a result, and both put their text in a `content` list of text blocks. Only the result names a call ID.